A landscaping design app runs two organizations on Claude Platform: one for internal experiments and one that carries client traffic. A contractor is about to wire the onboarding service to whichever credential she was handed first.

For Enterprise Frontier Safeguards (EFS) onboarding calls, the credential has to meet two conditions. It comes from the organization that carries the customers' traffic, and it has the Developer role or higher. The experiments organization is the wrong place to get it. Before any of this, the company's organization must be set up to offer EFS.

The role differs for the manual route. Marking a customer as eligible in the Claude Console, on the User profiles page, is done as an Organization Admin. The contractor uses the API credential for the service and leaves Console marking to an admin.